**Quran.ai: what the plugin is and where its material comes from**

Quran.ai is a plugin in the Claude marketplace, listed at claude.com/marketplace/plugins/quran-ai. Its listing presents quran.ai as "the official quran.com AI study companion from Quran Foundation (quran.org)" and says to use it for any question about the Quran.

The listing's central claim concerns grounding, which means basing a response on identified reference material. Three kinds of material are named: verified Arabic Quran text, translations and authentic tafsir. Tafsir is commentary that explains and interprets the Quran. By the listing's account, this material comes directly from the canonical sources of two sites, quran.com and quran.org. The second of these is the address that the listing gives for Quran Foundation, the organization behind the study companion.

Attribution accompanies the grounding. The plugin is described as "citing every source and linking referenced ayahs." An ayah is a verse of the Quran, so the description covers two practices: naming where each piece of material came from, and supplying a link to each verse that a response mentions. A reader who receives an answer drawing on a translation and a passage of tafsir would, on this description, see both cited.

On access, the listing is brief: "Study works without an account."